Aisha feeds a list of questions to Claude overnight. One of them fails, the script stops, and the remaining questions are never sent.

The cause is how the Claude Agent SDK reports failure: a single-shot `query()` yields an error result and then raises in Python, or throws in TypeScript. A loop that prints only success results shows nothing for that error result, and the exception ends the run. Placing the handler inside the loop, around each iteration of `query()`, lets the script report the failure and move to the next prompt. In Python:

```python
for prompt in prompts:
    try:
        async for message in query(prompt=prompt, options=options):
            if isinstance(message, ResultMessage) and message.subtype == "success":
                print(f"Q: {prompt}\nA: {message.result}\n")
    except Exception as error:
        print(f"Call failed: {error}")
```

The TypeScript version puts `try { ... } catch (error) { ... }` around the `for await` loop in the same position.